A garden-design chatbot has messy history. One reply hit the length limit mid-reasoning, and older replies came from a setup that did no reasoning at all. The developer starts writing a repair script that deletes the cut-off piece and fills blanks with placeholder text.

The Claude API needs none of these repairs. A thinking block that `max_tokens` cut off is accepted when a `user` message comes after it. That condition matters, since a request ending with a thinking block returns a 400 error. Text added to an empty thinking block is ignored, so placeholders accomplish nothing. With adaptive thinking, an assistant message that has no thinking block is valid, including history from a model or setting that didn't think.

The chatbot can send its stored assistant messages as they are and append the gardener's next message.